# The MuuMuu Domain Plugin's Fourteen Tools Compared by Job

MuuMuu Domain, the plugin that GMO Pepabo offers for its Muumuu Domain registration service, has fourteen tools. They can be sorted into three groups according to the job that they serve.

| Job | Count | Tools |
|---|---|---|
| Finding and buying domains | 4 | `search-domains`, `quote-domain-purchase`, `purchase-domain`, `get-domain-purchase-status` |
| Managing owned domains and their nameservers | 5 | `list-me-domains`, `get-me-domain`, `update-me-domain`, `get-me-domain-nameservers`, `update-me-domain-nameservers` |
| Handling DNS records | 5 | `list-me-dns-records`, `list-me-dns-records-by-fqdn`, `create-me-dns-record`, `update-me-dns-record`, `delete-me-dns-record` |

The names show a pattern. All ten tools in the second and third groups contain `me`, while none of the four tools for finding and buying domains does. Among the fourteen, only the DNS group has tools whose names begin with `create` or `delete`, which matches the plugin's support for listing, creating, updating and deleting DNS records. That group also has two listing tools, where the group for owned domains has one.

The buying group differs from the others in where its job ends. When a user starts a purchase, the connector (the plugin's link to the Muumuu Domain service) hands back a secure checkout link. The user then completes checkout themselves on muumuu-domain.com, with 3-D Secure. Because payment is made there, no card is charged from the conversation with the AI, even though one of the tools is named `purchase-domain`.